**Q: Do I have to tell the Claude API which earlier cache entry a follow-up message should resume from?**

No, the lookup is automatic. In a multi-turn conversation on the Messages API, you mark the final block of the final message with `cache_control` on each turn. When the follow-up message arrives, the prompt caching system looks up the longest sequence of blocks that was cached before and uses it.

The benefit is that an ongoing conversation keeps its context without the same information being processed over and over. You can see the match in the response's `usage`: `cache_read_input_tokens` reports the tokens in the conversation up to the previous turn. With the default lifetime, the follow-up needs to come within 5 minutes to read those blocks.